Priyanka administers Claude for a game studio. Her developers mostly use Remote Control, which lets them continue a local Claude Code session from another device, and one of them asks why he can't send a teammate a link to his conversation. Priyanka had left the sharing toggle off because its name mentions the cloud, and she figured it had nothing to do with sessions on people's own machines.

The name is narrower than its reach. **Share cloud sessions**, found in **Organization settings > Data and privacy**, has to be on for Remote Control sessions to be shared as well as cloud ones. If Priyanka is an Owner, she can enable it at claude.ai/admin-settings/data-privacy-controls; if not, she asks someone who is. Some compliance configurations still prevent sharing even with the setting on.